Subbly, as the Subbly Ecommerce Toolkit plugin describes it, is "a subscription commerce platform for subscription boxes, memberships and one-time products." The sentence appears in the description of the plugin's component named `subbly`, which is the starting point for any Subbly task. The plugin itself is listed in the Claude marketplace, and its job is to connect an AI assistant to a Subbly store.